When an integration needs to inspect or change the settings of a single Zoom Room, it sends `GET` or `PATCH` to that room's settings path. When it needs to use the room's controls, it sends `PATCH` to the room's events path instead. In the endpoint inventory kept by the partner-built Zoom plugin in anthropics/knowledge-work-plugins, the read is `getZRSettings`, the change is `updateZRSettings`, and the controls call is `ZoomRoomsControls`.

```
GET   https://api.zoom.us/v2/rooms/{id}/settings
PATCH https://api.zoom.us/v2/rooms/{id}/settings
PATCH https://api.zoom.us/v2/rooms/{id}/events
```